A test suite that imports a codebase's internals is not accepted as the judge of old and new code in Anthropic's Claude Code Migration Kit. A portable parity harness has to be built instead, before Step 1 begins. Validation has two sides, since the harness is tried on the original code and on code that was broken on purpose. The `code-migration` skill assigns this work to `prompts/00b-judge-setup.md` and instructs Claude to halt at its sign-off gate.